A developer of a freelance invoicing tool wants Claude account login tokens signed with RS256. He sets his authentication library's algorithm option to RS256, yet the tokens still show ES256 in the header's `alg` value, and the library now refuses them.

In Sign in with Claude (a Beta Service), a setting in a library or service changes only what that library or service accepts. It can't change how Anthropic signs. The one control that does is **ID token signing algorithm** on the app's **Settings** tab in the Claude Console.

To get RS256 tokens, someone with the Admin role in the Console organization opens the app from the OAuth apps page, sets that option to **RS256**, and clicks **Save changes**. If the invoicing tool's library can verify ES256, the preferred fix is to set the library to ES256 and leave the Console alone.